A per-message `output_config` lets Claude Sonnet 5.5 change effort (its token-spending level) mid-conversation on supported platforms, and the change preserves the prompt cache. One restriction applies: with `thinking: {"type": "between_tools"}`, the mode that responds without thinking first, a per-message `output_config.effort` at a different level returns a 400 error. Varying effort for each turn requires adaptive thinking, the default mode on Claude Sonnet 5.5.